Before launching a support agent for an electricity supplier, a developer wants to predict which of her tools Claude will turn up when it looks for one. She uses the regex variant of the Claude API's tool search tool, `tool_search_tool_regex_20251119`, where Claude 4.5 and later models search the catalog with case-insensitive Python `re.search()` patterns of up to 200 characters.

Three common patterns show what to expect:

- `"weather"` is a plain word, and it matches any tool whose name or description contains "weather".
- `"get_.*_data"` covers a family of names, such as `get_user_data` and `get_weather_data`.
- `"database.*query|query.*database"` offers two alternatives, so it matches the words in either order.

By the same logic, her `get_meter_data` tool falls under the second pattern, and a description reading "Query the outage database" falls under the third.